**Q: "API Error: Repeated 529 Overloaded errors" in Claude Code. I guess I burned through my usage limit?**

No, a 529 is not your usage limit, and it doesn't count against your quota. It means the API is temporarily at capacity across all users. By the time you see it, Claude Code has already retried several times. On the Anthropic API the message reads:

```text
API Error: Repeated 529 Overloaded errors. The API is at capacity — this is usually temporary. Try again in a moment. If it persists, check https://status.claude.com.
```

The final sentence varies by provider. Try again in a few minutes.